**The `resumption-2026-10-08` beta header**

`resumption-2026-10-08` is the beta header for Resumable Messages, a feature of the Claude API that is in beta. Resumable Messages lets a response pause and return a token with which the turn can be resumed. Pausing does not depend on streaming: a request that enables the feature can pause when it streams its output, and it can also pause when it asks for a single non-streamed response.